**Our incident runbook for Claude Models on Google Cloud (Anthropic managed) has two lines: revoke Google Cloud access, then interrupt the session. What's missing?**

The first line does not stop a Claude Managed Agents (beta) session or scheduled deployment, and the second leaves gaps. Add these steps:

- **Keys:** If a key might be exposed, rotate it at the service that issued it.
- **Workflow runs:** `user.interrupt` ends none of them. If the agent has runs open, also send a `user.message` asking it to stop them. An open run can keep the session `running`.
- **Schedules:** For a scheduled agent, pause or archive the deployment.

Send `user.interrupt` by itself. Finish by waiting for the session to go `idle`, then archive it to keep the history or delete it.